**Does prompt caching survive the Claude apps gateway, and can I get the longer cache lifetime?**

Standard prompt caching works. The Claude apps gateway forwards `cache_control` breakpoints, the markers Claude Code places on cacheable blocks, to every upstream provider. By default, the Claude Code CLI uses the 5-minute cache TTL (time to live) on gateway sessions.

The 1-hour TTL is opt-in, and you request it by setting it in a gateway policy. Check your providers first: set it only if your upstreams offer the 1-hour TTL for every model the gateway serves. When an upstream rejects the TTL, the request fails. If even one served model lacks 1-hour support upstream, keep the 5-minute default.